An app that prefers titles to summary text in Claude's thinking blocks can request them from the Messages API under the beta header `thinking-display-titles-2026-12-01`. How many arrive depends on the block: progress update blocks get one title at most, while reasoning blocks get any number from zero up, on the condition that the response is streamed. The `display` field of the `thinking` object selects this with the value `"titles"`:

```json
{
  "thinking": {"type": "adaptive", "display": "titles"}
}
```